A public library system runs a script that grants and revokes staff access to Claude add-ons. It works for the cataloging helper that headquarters published, but it has no way to change who can use a reading-list helper that one librarian built herself.

In the Claude Enterprise Plugins API, access depends on the plugin's `owner.type`. An `organization` plugin is governed by installation settings, which the script can set with `POST /v1/organizations/plugins/{plugin_id}/installation_settings/{target}` and remove with `DELETE` on the same path. A `user` plugin lives in one member's personal marketplace and is governed by shares. The API lists shares read-only:

```
GET /v1/organizations/plugins/{plugin_id}/shares
```

Only the librarian can change those shares, and she does it in claude.ai. The script should branch on `owner.type` and report shares without trying to edit them. The API is available to Claude Enterprise organizations only and needs an Enterprise Admin API key.